So that Claude knows where to find additional information in a Claude Code plugin skill, SKILL.md should end its core content with an "Additional Resources" section naming reference files and examples by path, each with a brief description, such as `references/patterns.md` for detailed patterns. Without any mention of `references/` or `examples/`, Claude doesn't know they exist. The skill-development skill in Anthropic's plugin-dev toolkit calls this omission "Missing Resource References".